A ceramicist sells through an online store and dreads digging out photos of every mug and bowl in her approved launch plan. If a Shopify or Square storefront is connected, the canva-creator skill in Anthropic's small-business plugin spares her most of that. During pre-flight, it tells Claude to read the product list first: titles, image URLs and prices for every product the brief names. That list becomes the starting photo inventory, and Claude asks only about products the store has no image for.

The pull is read-only. Nothing is uploaded to Canva until step 5 of Stage 2, the asset inventory stage, and then only the images that the approved calendar's slots need. If one of her bowls lacks a store photo, that bowl is the only product she is asked about.